**Actions versus listeners**

Actions and listeners in Anthropic's Email Agent Demo differ in what sets them off. An action is user-triggered: it runs when the user clicks it in the chat. A listener is event-triggered: it runs automatically. The demo's `action-creator` skill, which writes templates for actions, calls this the "key difference from listeners." A payment reminder that goes out when the user presses a button in the chat is therefore an action.